**Changing network settings without wrapping the HTTP layer**

A newsroom's headline assistant calls Claude through the Anthropic TypeScript SDK. To adjust a few low-level request settings, a developer wrote a wrapper around the built-in request function whose only job is to insert those settings. One call now needs different values, and the wrapper is growing special cases.

The `fetchOptions` object replaces that wrapper. It carries `RequestInit` options, the settings that `fetch` accepts, and it leaves the `fetch` function itself untouched. It can be given when the client is created or when a request is made. Where both are present, the request's values win over the client's.

```typescript
const client = new Anthropic({
  fetchOptions: {
    // `RequestInit` options
  }
});
```

The newsroom puts shared settings on the client and passes `fetchOptions` with the one unusual request. Proxies are configured through this object as well, using `dispatcher` on Node.js, `proxy` on Bun and `client` on Deno.